**attachVideo() and the deprecated renderVideo()**

`attachVideo()` is the method that the Zoom plugin's video-sdk/web skill says to use for displaying video in the Zoom Video SDK for Web. It returns a VideoPlayer element, and the app then appends that element to the DOM, the page's document tree. The alternative, `renderVideo()`, is deprecated. The skill, which is based on SDK v2.3.x, states the rule as "Use attachVideo() NOT renderVideo()" and covers the patterns in `examples/video-rendering.md`.